The `async_tools` value on a Claude Managed Agents (beta) scheduled deployment, either `{"type": "enabled"}` or `{"type": "disabled"}`, is copied by each session at the moment that session starts. An update to the value therefore takes effect from the next run. Enabling it has a possible price: async tools can add runtime costs and token costs to each run that the deployment performs.